A small team adds a new feature to its scheduling app, in which each customer connects their own Zoom account. The new Zoom REST API call is rejected with a message that includes the words `does not contain scopes`, and the product's lead developer needs to know what to change.

Scopes are the permissions attached to an app's token, so the message means that the token lacks ones the call needs. According to `common-issues.md`, the REST API troubleshooting guide in the Zoom plugin in Anthropic's knowledge-work-plugins repository, the fix is to add the scopes in Marketplace and, for User OAuth, re-authorize users.

Because this app uses User OAuth, where individual users grant it access, the developer has two steps. She first adds the missing scopes in Marketplace, and then the app's users go through authorization again.